Rafael supports a mixed fleet: Windows laptops in one office, Linux workstations in another, and a few Linux build servers that developers reach over SSH. He deployed the same folder and network limits for Claude's coding sessions everywhere and expects shell commands to be confined equally on all of them.

In Code, the embedded Claude Code interface in Claude Desktop on third-party (3P), those limits reach shell commands through a sandbox, so the outcome depends on where the sandbox runs. On Windows devices, shell commands run unsandboxed. The same is true on some other machines and configurations, so Rafael has to check each kind of device instead of assuming coverage. Linux needs preparation: on Linux devices and on Linux SSH hosts, he checks for and installs two packages for the sandbox. For the Windows laptops, he can't count on the sandbox to apply `allowedWorkspaceFolders` or `allowedEgressHosts` to shell commands.